**Moving a key out of a system prompt**

A developer who has pasted a service key into an agent's system prompt should remove it, and the same goes for a key written into the agent definition or sent in a message. Claude Managed Agents (beta) keeps secrets in vaults instead. Once the key is stored there, the developer attaches the vault at the moment the session or deployment is created, by listing the vault's ID in `vault_ids` (Java `vaultIds`, PHP `vaultIDs`, C# `VaultIds`, Go `VaultIDs`).